The Files API and code execution work together on Claude Platform for questions that require computing over a table. Upload the data file with the Files API, then let Claude query it by running code, in place of pasting the rows into the prompt. This approach fits aggregate work such as sums, filtered counts, group-bys and date filters, and it keeps the data file out of the prompt's input tokens.